Three items make up a spend-governance proposal for Claude Enterprise: the defaults being proposed, how often spend will be reviewed and by whom, and the rule that gets applied before any cap increase is approved. Together they cover the settings, the review habit and the handling of increase requests. An admin takes this package to the organization's budget owner to reach agreement on it.